Installs, permissions and Microsoft admin consent all work the way they did during the public beta, so a person who already had Claude's add-in running in Outlook had no step to take at general availability. Anthropic gave that guidance in its Claude changelog when it announced that Claude for Outlook, the add-in for a user's inbox and calendar, was available on all paid plans.